The effective organization settings endpoint, `GET /v1/compliance/organizations/{org_uuid}/settings`, has its own enablement. It is turned on per parent organization, separately from the rest of the Compliance API, and a parent without access to it receives 404 Not Found. If every request that you send to this endpoint comes back as 404, contact your Anthropic representative.